**Section 4.1, Overall Design: cross-references**

Section 4.1, Overall Design, in the NIH/FDA clinical protocol template of Anthropic's anthropics/healthcare clinical-trial-protocol skill points to three later sections for detail. Dose escalation or dose-ranging details should be contained in Section 6.1.2, Dosing and Administration. A planned interim analysis is noted in 4.1 with a reference to Section 9.4.6, Planned Interim Analysis. Any stratifications, such as sex, race/ethnicity, age or dose, are identified with a reference to Section 9.4.7, Sub-Group Analyses.